Agent loops built on the Claude API meet two kinds of stop that leave work unfinished. In the first, Claude is asking for a tool call, and the application's job is to run the tool and carry on; the Messages response marks this with the `stop_reason` value `tool_use`. In the second, the model has paused partway through an agentic flow and is able to pick up again; that case is marked `pause_turn`. Neither is the natural finish, which the API reports as `end_turn`.